**The first host in a Docker Compose MCP tunnel**

The first host is the only host where setup should run for a Claude Enterprise MCP tunnel on Docker Compose. Running setup on an added host carries two risks: it can add a second certificate authority (CA) to the tunnel, and it can replace that host's certificate. The rule covers both rerunning setup and running it with a new setup token. On research preview tunnels, these instructions apply from release 3.0.0 onward.